Olga runs a Model Context Protocol (MCP) server for managing documents. A teammate proposes filling it with two dozen quickly drafted message templates, including a birthday greeting writer and a recipe helper, none of which anyone has tried. She needs a standard for deciding what ships.

These templates would be MCP prompts, the sets of user and assistant messages that clients can use. MCP prompts should meet three criteria: high quality, well tested, and relevant to the purpose of the server that defines them. A prompt that formats a document suits Olga's server, while the recipe helper does not. The workflow for creating a prompt starts with writing and evaluating it, and defining it in the server comes after that, so untried drafts need evaluation first.